**`getContextUsage()` (Claude Agent SDK for TypeScript)**

`getContextUsage()` is a control method that version 0.2.86 of the Claude Agent SDK for TypeScript added. It retrieves a breakdown of context window usage by category. Version 0.2.86 also relaxed the `SDKUserMessage` type: `session_id` became optional, so callers no longer had to supply a session ID when sending user messages, because the SDK assigns one automatically.